**Q: A workflow thread was waiting on my client for a response, and now it shows `terminated`. I never touched it. What happened, and should I still answer?**

The server archived it, and `terminated` is the status of an archived thread. In Claude Managed Agents dynamic workflows (beta), each of a run's threads is archived no later than the end of its run. It can happen sooner, as soon as the thread returns its result or the run finishes with it.

If the thread is still running or waiting on your client at that moment, whether at the run's end or earlier, the server stops it first. A call from that thread that still waits on you is void, so it needs no answer.